# Worked Example: Taking a Brief to Published Content with AthenaHQ in Claude

Suppose a marketer wants to prepare a new piece of content through the AthenaHQ plugin listed in the Claude marketplace. The plugin's content workflows handle briefs, drafts and content, and they allow a user to create, revise, approve, publish, move, restore and delete them.

**1. Authenticate.** The marketer connects with AthenaHQ OAuth or with an API key. Whichever method is used, the plugin reaches only the organization and websites available to the authenticated account.

**2. Confirm the account context.** Before starting, the marketer can check which websites are accessible and review credit usage. Date ranges and authorized user lookups belong to the same account context group.

**3. Set up supporting items.** The listed tools for adding things to the workspace include `create_topic`, `create_pillar`, `create_prompts`, `create_location`, `create_saved_view` and `add_brand_facts`. The marketer might add a topic and a few brand facts here.

**4. Work on the piece.** Three listed tools name steps of the content process: `approve_brief`, `create_content` and `edit_content`. The marketer approves the brief, creates the content and edits it. Publishing is one of the workflow's supported actions once the piece is ready.

**5. Remove what is unwanted.** If a piece should not stay, the listing includes `delete_content`. Supporting items have their own deletion tools: `delete_topic`, `delete_pillars`, `delete_prompt`, `delete_location` and `delete_brand_facts`. For briefs, drafts and content, the workflows also include moving and restoring.